**Q: I'm new to managing Claude Desktop. How do I have a script supply the collector's auth header, and will users see a prompt?**

In Claude Desktop on 3P (third-party deployments), set `otlpHeadersHelper` ("OTLP headers helper script", since 1.30096.1) to the script's full path. The app runs it with no arguments, and it prints headers for your OpenTelemetry collector as JSON:

```json
{"Authorization": "Bearer …"}
```

These headers take priority over `otlpHeaders` (static headers) and `otlpAuthMode` (Collector authentication).

Approval depends on delivery. A value set in an MDM profile, the local configuration file or the Enterprise Admin Console needs none. A value delivered by a bootstrap server applies only after the user approves it, unless machine-scoped device management set that server's address. The `trustBootstrapDelivery` key overrides that default.